**Q: My wrapper script in a Claude Code self-hosted environment already has `CCR_SESSION_ACCOUNT_EMAIL`. Handy! Can I gate access on it and skip dealing with the JWT?**

Not for access control. Wrapper scripts, which run inside the session before Claude starts, receive `CCR_SESSION_ACCOUNT_EMAIL` as the creator's email pre-extracted from the session token without signature verification. It's suitable for labelling, such as commit trailers, but not for auth decisions.

For an auth decision, decode the token with the runner binary, which verifies the signature and checks expiry:

```bash
"$CLAUDE_RUNNER_CLAUDE_BIN" self-hosted-runner decode-token
```

It prints the claims as JSON but doesn't check `iss`, `aud`, or `ccr:role`, so compare those yourself when your decision depends on them. Self-hosted environments are in public beta on Team and Enterprise plans.